# Decision guide: when to run a custom tool in a Managed Agents session on Amazon Bedrock

A custom tool is run by your client, which then sends the result back. In the beta Claude API for Managed Agents on Amazon Bedrock, the session event stream emits `BetaManagedAgentsAgentCustomToolUseEvent` when the agent calls one. The right response depends on whether that event includes `evaluated_permission`.

**If `evaluated_permission` is present, act on arrival.**

| Value | Client action |
|---|---|
| `allow` | Run the tool and send `user.custom_tool_result`. |
| `ask` | Send `user.tool_confirmation`. |
| `deny` | Do not run the tool. |

Do not wait for `session.status_idle`, the event that reports the agent has paused for input. The session remains `running` while it has other work, so an idle event for this call can arrive much later or never.

**If `evaluated_permission` is absent, wait.** No decision is shown, and the server may have refused the call. Run the tool only after a `session.status_idle` event lists the call's id in `stop_reason.event_ids`. This rule holds even when the wait is long or the listing never happens.

**In either case, watch for a result you did not send.** The server can close a call before your client answers, for example at an interrupt. You can tell because a result for the tool use event's id, not sent by your client, appears on the thread that made the call. That call is over. Leave the tool unstarted if it has not begun, stop it if it is running, and send nothing more for that id.